**My plan for tracking advisor calls in Claude Managed Agents: catch `agent.tool_use` to see the call start, then mark the advice as delivered when the advisor thread goes idle. Sound right?**

Both halves would fail. When the primary thread consults its advisor model, Managed Agents (beta) emits no `agent.tool_use` event and no `agent.thread_message_sent` event, so there is nothing of that kind to catch. The consultation typically first appears as `session.thread_created` with `agent_name` set to `anthropic.advisor`.

Idle is also the wrong signal for delivery. The advice is not guaranteed to arrive before the advisor thread's `session.thread_status_idle` or `session.thread_status_terminated` event, so neither one proves the advice has landed. Mark delivery when you see the `agent.thread_message_received` event whose `from_agent_name` is `anthropic.advisor`.